To clear a web view through the Layers APIs of the Zoom Apps SDK (`@zoom/appssdk`), an app passes that view's `webviewId`. The Zoom plugin in anthropics/knowledge-work-plugins documents both the drawing call and the clearing call in its `zoom-apps-sdk` skill's API reference, and the two examples use the same identifier:

```javascript
await zoomSdk.drawWebView({ webviewId: 'my-view', x: 0, y: 0, width: 400, height: 300, zIndex: 2 });
await zoomSdk.clearWebView({ webviewId: 'my-view' });
```

Position, size and `zIndex` are given in the drawing example only. The method that does the clearing is `clearWebView(options)`.